A consultancy sells an audit-report generator, and its clients host it in different places: some call Anthropic directly, some use Google Cloud, some use Microsoft. Reports outgrow a single request, and the engineers want one model list for all of them. Resumable Messages let a paused turn continue in a later request, and four platforms share the same list: the Claude API, Claude Models on Google Cloud (Anthropic managed), Claude Models on Google Cloud (Google managed), and Microsoft Foundry (hosted on Anthropic). On these, the feature is in beta on the Messages API for:

- Claude Fable 5.2, 5.1 and 5
- Claude Mythos 5.2, 5.1 and 5
- Claude Opus 5.6, 5.5, 5 and 4.8
- Claude Sonnet 5.6, 5.5 and 5
- Claude Haiku 5.5

Microsoft Foundry (hosted on Azure) is a separate case with a shorter list.